A nightly job at a retailer has failed, and the engineer who maintains it suspects that other jobs share the same flaw. She needs to find the cause, and she does not want to patch one job and then meet the same failure elsewhere next week.

Anthropic's webinar "Claude Code for Data Engineering", available on demand on claude.com, lists both halves of her problem among the things it teaches. The first is how to analyze a pipeline failure with Claude as the investigator. The second is how to orchestrate class-wide remediation through Claude, that is, a fix applied across the whole class of problem. The webinar covers how Anthropic's data engineering team gives much of its reactive work to Claude, and it demos the Claude Code workflows the team uses daily.